**Matching the model to the task in Claude Code**

A light task with a well-defined scope is the occasion to move Claude Code to the cheaper of two models, Sonnet, whose cost is below that of Opus. Work that is complex and spans many steps, which covers most coding, calls for beginning with Opus. The recommended order is Opus first, then a change to Sonnet when the task at hand is lighter.